Anyone answering questions inside Claude Enterprise should know that their email address is attached to the response in the CSV export, so in-product surveys are not anonymous. Answers reach the org's admins, Anthropic's access is limited to what running the service requires, and PHI or other regulated data should be kept out. Admins don't have to wait for the end date to read what comes in: the response rate, surface and group breakdown, multiple-choice bar charts and group-filterable written answers all refresh during the survey.